**I'm writing the rollback plan for our upgrade to Claude Opus 5.6. If adaptive thinking disappoints, we just put `budget_tokens` back, right?**

That plan won't work on Claude Opus 5.6. Claude 4.7 and later models reject `thinking.type` set to `"enabled"`, and the Claude API answers such a request with a 400 error. Extended thinking, the fixed-budget mode, depends on that value, so these models have no rollback to it. Restoring a budget is possible on Claude Opus 4.6 and Claude Sonnet 4.6, where extended thinking is deprecated but still works.

On the newer model, adjust thinking depth through `output_config.effort` and compare levels on your own evaluations. Before moving traffic, run a sample of real requests and check answer quality, latency and `usage.output_tokens_details.thinking_tokens` against earlier results.